**I'm new to RocketReach and saw it in the Claude marketplace. I take it there's a way to test it without paying first?**

Yes, according to RocketReach's own listing in the Claude marketplace, which says "Try for free at rocketreach.co". That points you to RocketReach's website for the free option, while the marketplace page is where the "Add to Claude" button for the connector appears. One plan-related condition is stated on the same listing: the depth of buyer intent data, one of the signals RocketReach offers for prospecting, depends on your plan.